**No usable credit or a spend limit? The response won't say**

Your back end bills a Claude API request to a customer, and that customer's organization has nothing on its account that can pay, perhaps because it holds only ineligible promotional credit. The API can refuse with status 402, and it never charges you in the customer's place. Reading the response won't tell you whether missing credit or a spend limit was the reason. In Linked billing, a Claude Platform OAuth feature in beta, the error associated with this refusal is `linked_organization_spend_limit_reached`.